**`client.beta.sessions.events.stream`**

`client.beta.sessions.events.stream` in the Claude Python SDK reads the events of a Claude Managed Agents session. Event types include `agent.custom_tool_use` (a call to your custom tool, with `id`, `name` and `input`), `agent.tool_use` (a tool such as bash, with `name` and `input`), `agent.message` (content blocks with text), and `session.status_idle`. `BETAS` holds the values for the `betas` parameter.

```python
with client.beta.sessions.events.stream(session.id, betas=BETAS) as events:
    for event in events:
        if event.type == "agent.message":
            print("".join(b.text for b in event.content if b.type == "text"))
```